After six people edited a lease, a legal secretary suspects that "Tenant" became "Lessee" somewhere, that a reference to clause 9.2 points nowhere, and that a paragraph number was skipped. Searching one word at a time is slow. Checking a document for internal consistency and quality, known as document QA, is a use case of Claude for Word, the add-in for Microsoft Word on Pro, Max, Team, and Enterprise plans. With the lease open, the secretary can ask:

* "Flag inconsistent defined terms and broken cross-references."
* "Check the numbering scheme for gaps."
* "Is the same party referred to by different names anywhere in this document?"

Any fixes made as tracked changes should be reviewed before they are accepted. Claude for Word is not recommended for litigation filings or audit-critical documents without verification.